A coffee roaster's wholesale site converts its Pydantic `Order` class to a JSON schema and sends the resulting dict to Claude's beta Messages endpoint to shape the reply. The `anthropic` Python SDK 1.x dropped the `output_format` parameter from `client.beta.messages.create()`, which leaves two routes.

```python
# 0.x
client.beta.messages.create(..., output_format={"type": "json_schema", "schema": Order.model_json_schema()})

# 1.x, keeping create()
client.beta.messages.create(..., output_config={"format": {"type": "json_schema", "schema": Order.model_json_schema()}})

# 1.x, usually better
client.beta.messages.parse(..., output_format=Order)
```

The first keeps the same dict and nests it under the `"format"` key of `output_config`. If the call already passes an `output_config`, for example one that sets `effort`, merge the key into it. The second switches to the `parse()` helper and hands over the class directly. Since the roaster already has `Order` as a class, `parse()` is the usual pick.